Maintaining a table of what Claude may edit or merely read on GitHub from Slack falls to one developer at a smart-thermostat maker, whose code spans several GitHub organizations.

The Claude Tag Activity Feed provides the deltas. A Bundle's `ccr_agent_proxy_profile_updated` event has `github_access_changes`, with one item for each GitHub organization whose access changed. Write access changes come as names in `repos_added` and `repos_removed` and as GitHub IDs in `repo_ids_added` and `repo_ids_removed`. Read-only changes come as GitHub IDs in `read_only_repo_ids_added` and `read_only_repo_ids_removed`.

The table should be keyed on IDs, since a name can be out of date. When `repos_truncated` (write access) or `read_only_repo_ids_truncated` (read-only) is `true`, a long list was cut, and the Bundle's repository lists show what is stored. The Claude Tag API is in beta, for Claude Enterprise organizations only.